A QA engineer, Ingrid, needs fake data so that her tests can run offline. The code under test reads a skill's revision history from the Claude API, and her hand-written stub guessed at field names such as "date" and "title".

The example 200 response of the List Skill Versions endpoint (`GET /v1/skills/{skill_id}/versions`) gives her real names. Each item in its `data` array shows six fields: `id`, `created_at`, `description`, `name`, `skill_id` and `type`.

```json
{
  "id": "id",
  "created_at": "2024-10-30T23:58:27.427722Z",
  "description": "description",
  "name": "name",
  "skill_id": "skill_01JAbcdefghijklmnopqrstuvw",
  "type": "skill_version"
}
```

In the example, `created_at` is a timestamp string, `skill_id` names the skill, and `type` has the value `"skill_version"`. Ingrid copies the item into her fixture. She avoids asserting the exact shape of `skill_id`, because the format and length of skill IDs may change over time.